Lucas changed the tax calculation in an invoicing service. By the afternoon his GitHub pull request has two red checks and a conflict with the main branch. One check tests his tax function. The other fails because of a reporting module that he never edited.

PR Steward, a Claude agent in public beta on Team and Enterprise plans, treats these problems differently. For a failing check, it attempts a fix when the cause is in code that the pull request touches. The tax test qualifies. The reporting failure has its cause outside Lucas's change, so it doesn't meet that condition.

For a merge conflict, PR Steward attempts to merge the base branch in and resolve the conflicts. The base branch is the one that the pull request targets, which is main for Lucas. Both kinds of work are attempts, so he should check the commits that appear on the pull request.